Pasting a toolset snippet into a wedding-planner app, a developer finds that PHP cannot resolve any of the long class names, because the file has no imports for them.

Configuring the agent toolset of Claude Managed Agents in the PHP SDK uses five classes, all in the `Anthropic\Beta\Agents` namespace:

```php
use Anthropic\Beta\Agents\BetaManagedAgentsAgentToolset20260401Params;
use Anthropic\Beta\Agents\BetaManagedAgentsAgentToolsetDefaultConfigParams;
use Anthropic\Beta\Agents\BetaManagedAgentsAutoPolicy;
use Anthropic\Beta\Agents\BetaManagedAgentsWebFetchToolConfigParams;
use Anthropic\Beta\Agents\BetaManagedAgentsWebSearchToolConfigParams;
```

Each is built with its static `::with()` method. The first is the toolset itself, and the second fills its `defaultConfig:`. The third is the `auto` permission policy, under which calls can pause for approval. The last two go in `configs:` and switch `web_fetch` and `web_search`. Calls such as `BetaManagedAgentsAutoPolicy::with()` in this form need PHP SDK 1.0.0+, since earlier versions require a `type:` argument on most `::with()` calls.